A `[verify]` or `[verify-pinpoint]` tag on a citation tells the reviewing lawyer that it came from web search or from the model's knowledge, and that no one should rely on it until it has been checked against a primary source. Citations pulled through a connected research tool instead carry a tag naming their source, which makes them traceable. This tiering, meant to send verification time where it matters, belongs to regulatory-legal, the Regulatory Counsel Plugin in Anthropic's claude-for-legal repository.